An infrastructure lead at an online furniture retailer has been told the company is leaving Google's cloud for Amazon's. Management wants to know what replaces each piece, what it will cost, and how to back out if something breaks.

The Migration to AWS plugin, from the Claude plugin marketplace on claude.com, covers those questions for moves from Google Cloud Platform (GCP) to Amazon Web Services (AWS). Its listing describes four things it does. It analyzes the existing GCP resources defined in Terraform, the `.tf` files that describe the infrastructure. It maps those resources to AWS equivalents using a re-platform strategy, for example Cloud Run to Fargate. It estimates costs with live AWS pricing data. Finally, it produces a detailed execution plan that includes risk mitigation and rollback strategies, which answers management's question about backing out.